**Owning egress removes the secret-substitution point**

Once outbound traffic leaves through your own network, Anthropic has no place to swap a stored secret into it. That is the situation in a `self_hosted` Claude Managed Agents (beta) environment, where an agent that needs a secret should rely on MCP credentials or on a custom tool that runs host-side. The feature that is not yet supported there is the vault `environment_variable` credential. It remains available in `cloud` environments, since Anthropic manages their egress and performs the substitution.